Analytics Agent, a plugin by Atlan in the Claude marketplace, can run helper agents in the user's session. Atlan's listing ties this to two moments: when the user starts a build, and when the user starts an accuracy check. The listing puts it in the plugin's own voice: "When you start a build or an accuracy check, I can run helper agents in your session, and I say so first."